**I was browsing anthropics/claude-quickstarts and found the openshell-policy-advisor skill in the self-hosted sandboxes folder. I assume Anthropic wrote it for that quickstart, right?**

No, it is NVIDIA's. The skill file, found under `managed-agents/self-hosted-sandboxes/openshell-policy/sandbox/openshell-skills/`, is one of two files that make up NVIDIA OpenShell's policy advisor guide. The README in that folder says both were taken unmodified from OpenShell v0.1.2. They carry the notice "Copyright (c) 2025-2026 NVIDIA CORPORATION & AFFILIATES" and are under the Apache License 2.0, with the license text in `LICENSE` beside the README and a pointer to `NOTICE` at the project root.

Because the copies come from v0.1.2, the README advises replacing them with the same files from whichever OpenShell release you run.